Amazon Bedrock (bedrock-runtime) and Claude Platform on AWS both offer mid-conversation system messages, which are system instructions added after a Claude conversation starts, but with different coverage. The bedrock-runtime list has twelve models, including Claude Mythos 5.2 and Claude Mythos 5.1, and names only the Messages API through InvokeModel, not Converse. Claude Platform on AWS lists ten models with no Mythos version, and makes the feature available in Managed Agents, as a `system.message` event, as well as in the Messages API.